The `scripts/` folder of the scvi-tools skill, part of Anthropic's Bio-Research plugin, provides seven modular command-line pipeline scripts that can be chained together or modified as needed. `prepare_data.py` does quality control (QC), filtering and highly variable gene (HVG) selection. `train_model.py` trains any scvi-tools model, and `cluster_embed.py` computes neighbors, UMAP and Leiden clustering. `differential_expression.py` runs differential expression (DE) analysis, `transfer_labels.py` transfers labels with scANVI, `integrate_datasets.py` integrates multiple datasets, and `validate_adata.py` checks data compatibility.